# How to Draft an Investment Committee Memo with `ic-memo`

This guide covers `ic-memo`, a slash command in the private-equity vertical plugin of Anthropic's anthropics/financial-services repository on GitHub. Use it when you need a draft memo for an investment committee, abbreviated IC.

**1. Decide whether to name the company.** The command takes a company name as its argument, and its argument hint is "[company name]". What Claude is instructed to do depends on your choice:

| What you supply | Instruction to Claude |
|---|---|
| A company name | Use that name |
| No company name | Ask you for the target and the available materials |

If you run the command with no argument, be ready to say which company is the target and what materials you have.

**2. Know what the draft draws on.** The command tells Claude to load the `ic-memo` skill, which shares the command's name, and then to produce a structured IC memo. That memo is meant to synthesize three things:

- due diligence findings
- financial analysis
- deal terms

**3. Send the draft for review.** According to the repository's README, memos of this kind are analyst work product that a qualified professional should review, and nothing in the repository is investment advice. The README adds that its agents do not make investment recommendations, that every output is staged for human sign-off, and that you are responsible for verifying outputs.

**4. Read the definition if you want the exact wording.** The command's file is `plugins/vertical-plugins/private-equity/commands/ic-memo.md`, where its description is given as "Draft an investment committee memo".